When an identity inside a Claude API organization belongs to something other than a person, it consists of just a name and the organization it sits in. Its authorization is held by the federation rules that reference it, so those rules are where to look for it. This named non-human identity is called a service account, and it appears in API responses as a `ServiceAccount` object whose `type` is `"service_account"`.